**So Enterprise Frontier Safeguards just means Anthropic turns off monitoring for big customers, right?**

No. Automated safety monitoring is one of the two parts of Enterprise Frontier Safeguards (EFS), so it stays in place. The other part concerns where the data lives: a customer gets the option to keep retained monitoring data in cloud infrastructure that the customer controls.

Retained data matters because of how Anthropic treats Covered Models such as Claude Fable 5.2, Fable 5.1, and Fable 5, which are designated for extra safeguards. Some misuse only becomes detectable across many requests, so the safeguards operate over a retained window of usage data. EFS is meant for organizations whose privacy or regulatory obligations make Anthropic-held retention difficult, and it rolls out in phases starting in Fall 2026.